**Mounting a GitHub repository in Claude Managed Agents with the Python SDK**

A GitHub workflow in Claude Managed Agents is set up in two calls. The first, `client.beta.agents.create(...)`, defines the agent: its model, its tools and the MCP servers that it may call. It carries no authentication. The second, `client.beta.sessions.create(...)`, starts a session for that agent, attaches the vault that holds the MCP credential and mounts the repository.

```python
import os

agent = client.beta.agents.create(
    name="GitHub Agent",
    model="claude-opus-5-6",
    mcp_servers=[{
        "type": "url",
        "name": "github",
        "url": "https://api.githubcopilot.com/mcp/",
    }],
    tools=[
        {
            "type": "agent_toolset_20260401",
            "default_config": {"enabled": True, "permission_policy": {"type": "auto"}},
            "configs": [
                {"name": "web_fetch", "enabled": False},
                {"name": "web_search", "enabled": False},
            ],
        },
        {"type": "mcp_toolset", "mcp_server_name": "github"},
    ],
)

session = client.beta.sessions.create(
    agent=agent.id,
    environment_id=env_id,
    vault_ids=[vault_id],
    resources=[{
        "type": "github_repository",
        "url": "https://github.com/owner/repo",
        "authorization_token": os.environ["GITHUB_TOKEN"],
        "checkout": {"type": "branch", "name": "main"},
    }],
)
```

Three parts of the agent definition deserve attention. The `mcp_servers` entry names the GitHub MCP server `github` and gives its URL. The `mcp_toolset` entry in `tools` refers to that server, so its `mcp_server_name` repeats the server's `name`. The `agent_toolset_20260401` entry enables the agent toolset by default under an `auto` permission policy, and its `configs` list turns off `web_fetch` and `web_search` individually.

On the session side, `env_id` identifies an environment, the reusable configuration template for the session's container, and `vault_id` identifies a vault that contains the GitHub MCP OAuth credential. The `github_repository` resource clones the repository into the container before the agent begins, here checked out at the `main` branch, with the token read from the `GITHUB_TOKEN` environment variable.